Higher usage consumption than a regular chat is to be expected whenever Claude does work on the web. Picking one browser over the other does not avoid it. A Team or Enterprise organization sees this with the Claude in Chrome extension and also with the desktop app's built-in browser, because it applies to web tasks in either one.